After rolling out a Claude Code upgrade, an IT administrator at a publishing house notices that a tool server she had kept off her approved list is now loading for staff. The server is a stdio MCP (Model Context Protocol) server defined in `managed-mcp.json`, and it uses a `${VAR}` placeholder only in its `env` block.

Claude Code 2.1.305 (October 20, 2026) changed how the allowlist treats such servers. `allowedMcpServers` stopped filtering `managed-mcp.json` stdio servers that use `${VAR}` only in `env`, so one that the allowlist left out loads on upgrade. Omitting it from `allowedMcpServers` no longer blocks it. To keep the server off, the administrator adds it to `deniedMcpServers`. She should check `managed-mcp.json` for other stdio servers with the same pattern.